"How Cresta turned CX expertise into an agent builder on the Claude Agent SDK" is an article that Anthropic published on claude.com on October 5, 2026. It belongs to the series "How startups build with Claude," which looks at the decisions behind AI products. The article describes how Cresta, a customer experience (CX) company, built Conductor on the Claude Agent SDK. Conductor is an agent that helps developers build and improve other agents.